A site reliability engineer at a media company learns that developers are building an agent on the machinery behind Claude Code. He wants to know where it writes files, where its progress is saved, and whether he can watch it in the dashboards he already has.

The developers are using the Claude Agent SDK, which lets teams build their own agents on the same machinery that runs Claude Code. Through that machinery it provides many elements of production infrastructure. The agent gets a real filesystem to work in. Session state is persisted locally or on external storage. Observability is exportable through OpenTelemetry into whatever monitoring stack a team already runs, which answers his dashboard question. Anthropic's Applied AI team adds that as agents moved from local development into production, teams still needed managed infrastructure and deployment at scale.